An administrator at a retail chain, Olga, was tidying Plugin settings in her Claude Enterprise organization. One company-owned Plugin followed its marketplace's default, and she planned to write that same value explicitly for the whole company, assuming that a matching value would be harmless.

That write does have an effect. With the Plugins API's Set Plugin Installation Setting endpoint, a request to

```
POST /v1/organizations/plugins/{plugin_id}/installation_settings/organization
```

makes the Plugin stop inheriting its marketplace's default. This happens even when the `installation_preference` she sends is identical to that default. The Plugin then holds an organization-wide setting of its own.

Olga's choice follows from what she wants. If the Plugin should keep inheriting from the marketplace, she leaves the `organization` target unwritten. If she wants the company-wide setting held by the Plugin itself, she writes it.